**System prompts and the non-promptable classification**

A system prompt that your product adds to Claude requests doesn't turn open-ended instructions into limited ones. On Claude Platform, instructions count as open-ended whenever end customers (your own customers) can type their own requests, with or without a system prompt in place. To be classified as non-promptable, which means reliably limiting the instructions, the output, or both, an offering needs guardrails in the product. A system prompt by itself isn't enough.